**Q: CS0104 on `MessageCreateParams`. Anthropic C# SDK, one file, beta and regular Claude calls. Fix?**

Your file imports both `Anthropic.Models.Messages` and `Anthropic.Models.Beta.Messages`. Each namespace defines a `MessageCreateParams`, and the beta one has no `Beta` prefix, so the compiler can't tell which you mean. The same ambiguity hits the other unprefixed names.

If the file can do without non-beta types, the safest fix is to import only the Beta namespace. When it needs both, keep the beta import and give the non-beta namespace an alias:

```csharp
using Anthropic.Models.Beta.Messages;
using NonBeta = Anthropic.Models.Messages;  // only if you also need non-beta types
```

After that, a bare `MessageCreateParams` is the beta type, which goes to `client.Beta.Messages.*`. `NonBeta.MessageCreateParams` is the non-beta type, which goes to `client.Messages.*`.